**Auto-approving tools in a scripted Claude Code run**

A script that has Claude fix a bug through `claude -p` can approve tools in advance so that no permission prompt is raised for them. The way to do so is to name the tools in the `--allowedTools` flag:

```bash
claude -p "Find and fix the bug in auth.py" --allowedTools "Read,Edit,Bash"
```

The list grants approval and is not the complete set of usable tools. Claude Code also runs a call to a tool outside the list, provided that the call needs no approval.